**Getting a refused turn out of a threaded conversation**

A continue request on a Claude API message thread (beta header `message-threads-2026-08-12`) sends only new messages on top of the server-stored conversation, so it can't delete a turn the server may already have kept. That matters when Claude declines to answer. To get rid of the declined turn, abandon the thread and send a fresh create request in which the triggering turn is left out or reworded. The signal for this recovery is `stop_reason: "refusal"` in the response. Developers using the SDK thread helper get it automatically: the helper doesn't keep the refused turn, and its following turn starts a new thread.